**Quick way to see the disk situation with MSApps Mac Agent Hygiene?**

Run the plugin's slash command:

```
/hygiene-status
```

It gives a disk hygiene snapshot for the Mac you are on. The snapshot covers four things: free space, caches, stale worktrees, and LaunchAgent state. The LaunchAgent is the daily job that MSApps Mac Agent Hygiene uses, alongside an MCP server, to keep a Mac running Claude Code agents from filling its disk. `/hygiene-status` is one of three components in the plugin's Claude marketplace listing; the other two are Mac Agent Hygiene, which runs on your computer, and the `mac-agent-hygiene` skill.